**Two checks when a memory write is refused**

When a Claude Managed Agents agent cannot save a file below `/mnt/memory/`, start with the target path. If it lies outside the directory of every attached memory store (beta, persistent text documents), the failure comes from the parent directory, which the sandbox mounts read-only. If the path is inside a store's directory, look at how that store was attached. Filesystem-level enforcement blocks every write to a store whose `access` is `read_only`. These checks concern mounted stores, which Amazon Bedrock does not use.